# How to set a per-user token cap in Claude Desktop on 3P

Three managed-configuration keys limit how many tokens each user of Claude Desktop on 3P (third-party mode) can use in a stretch of time called a window.

1. **Set the cap.** `inferenceMaxTokensPerWindow` (since 1.2581.0) takes an integer of 1 or more and limits each user's input and output tokens per window. Unset means no limit.
2. **Set the window length.** `inferenceTokenWindowHours` (since 1.2581.0) accepts 1 to 720 hours. The cap does nothing without it. The count returns to zero when a window ends, and a user's next window begins the first time they use the app afterward. A value of 24 therefore does not follow calendar days.
3. **Choose the warning point.** `inferenceTokenWarningPercent` (since 4.29.0) accepts 1 to 100 and is 75 when unset. At 100, users get no warning until the limit itself. It has an effect only when both keys above are set.
4. **Arrange an alert for administrators.** Set `otlpEndpoint` and keep `otlpDesktopLogLevel` at something other than `off`. A device on which the limit stops Claude then sends `custom3p_token_limit_reached` to your collector, which can alert an admin.

Three limitations affect planning. Cached tokens are left out of the count, so the cap does not cap your bill. Someone who works on two devices can have a separate count on each. Usage is tallied each time Claude finishes a reply, so a single long-running request can hit the limit before any warning appears.